**Q: My connector is listed in `.mcp.json`, so the commercial-legal setup interview will show it as connected. Correct?**

Being listed is not enough. The cold-start-interview skill of the Commercial Counsel plugin (`commercial-legal` in anthropics/claude-for-legal) separates two states. A connector listed in `.mcp.json` is *available*. A connector that is actually responding is *connected*. The skill says of the two: "These are different, and confusing them destroys trust." It therefore instructs Claude to test the connection, where it can, by calling a simple MCP (Model Context Protocol) tool such as a list or a search, and to mark the connector with ✓ only when that call returns a successful response. A ✓ based on configuration alone is never allowed.